**Q: Is Claude's computer use tool just one tool? I'm sizing up a desktop driver and want to know how big the surface is.**

It's a set of 17 tools. Through the computer use tool, Claude receives screenshots of a desktop and uses the mouse and keyboard. In the Python and TypeScript SDKs, the computer toolset class (in beta, through the Messages API on select models) connects those tools to a driver that you supply, since the SDK includes neither a desktop nor a ready-made driver.

The class's `configs` constructor option sets which members of the toolset are enabled, and the `confirm` option takes a callable that approves or refuses each call. You hand the 17-tool set to the tool runner as a single instance in `tools`, and each call carries the `toolset_name` value `computer`.